The scores make no sense to a mobile developer testing her Claude Code plugin: Claude acts as though her app-store checklist skill doesn't exist, and she finds that the plugin wasn't detected for the case at `evals/checklist/prompt.md`.

In `claude plugin eval`, which needs Claude Code v2.1.269 or later, the `plugins` field of a case lists the plugin directories under test. Left unset, it defaults to the nearest enclosing plugin. When auto-detection doesn't find yours, name it explicitly:

```markdown
---
plugins: ["../.."]
---
Review my app listing before I submit it.
```

Paths in `plugins` are relative to the case directory, not to the folder where you type the command. From `evals/checklist/`, the path `../..` climbs two levels to the plugin's own directory.